**Q: Safe to run `json.loads` on whatever `run_subagent` returns in the Claude orchestration mode example?**

No. The function in this Python Claude API example returns a string by three routes, and only the first is built as JSON.

1. The subagent calls the `report_findings` tool. The loop returns the tool's input serialized with `json.dumps(block.input, indent=2)`.
2. The response has a `stop_reason` that is neither `tool_use` nor `pause_turn`. The loop returns the response's text blocks joined together:

```python
text = "".join(
    block.text for block in response.content if block.type == "text"
)
```

3. The loop uses up its `MAX_SUBAGENT_TURNS` iterations. It returns the fixed message "(subagent hit the turn limit before finishing)".

Code that parses the return value has to allow for the two plain-text cases.